The design-playground template, found in the playground skill of the Playground plugin (GitHub repository anthropics/claude-plugins-official), tells Claude to fit a playground's prompt output to the way the user styles their work. The prompt output is the text a user copies after adjusting the controls. If the user is working in Tailwind, Claude suggests Tailwind classes. If the user is working in raw CSS, Claude uses CSS properties.